**`text_editor_code_execution_view_result` and `text_editor_code_execution_create_result`**

`text_editor_code_execution_view_result` is what the Claude API code execution tool returns after Claude views a file with the text editor sub-tool. Its fields are `file_type`, `content`, `num_lines`, `start_line` and `total_lines`. `text_editor_code_execution_create_result` follows a create command and has one field, `is_file_update`, which says whether the file already existed.

```json
{
  "type": "text_editor_code_execution_view_result",
  "file_type": "text",
  "content": "{\n  \"setting\": \"value\",\n  \"debug\": true\n}",
  "num_lines": 4,
  "start_line": 1,
  "total_lines": 4
}
```